**Caching Results (plugin-dev, mcp-integration)**

"Caching Results" is one of the performance patterns in the mcp-integration tool-usage guide of Anthropic's plugin-dev toolkit for Claude Code. It concerns expensive Model Context Protocol (MCP) operations in plugin commands. The guide recommends saving the output in a variable, drawing on it for later operations, and fetching again only when the data changes.

```markdown
Steps:
1. Call expensive MCP operation: mcp__plugin_api_server__analyze
2. Store results in variable for reuse
3. Use cached results for subsequent operations
4. Only re-fetch if data changes
```